Real decisions rest on Claude certifications, in Anthropic's account: companies consider certified practitioner counts when vetting who will work on their systems, and the same counts set a firm's standing in the Claude Partner Network. Anthropic holds that a credential can support such decisions only if the assessment is rigorous, and this is its reason for supervising exams (proctoring) and verifying each test taker's identity.